**I've decoded my Idira SWA token. What should the values be for the Claude API to accept it?**

Check four fields of the JWT-SVID from Idira Secure Workload Access (SWA) against your Workload Identity Federation setup:

| Field | Should be |
| --- | --- |
| `iss` | The issuer URL you registered |
| `sub` | The SPIFFE ID that your federation rule matches |
| `aud` | A value containing `https://api.anthropic.com` |
| Lifetime (`exp - iat`) | At most `3600` seconds, unless you raised the issuer's maximum |

A wrong `aud` is corrected at the point of request: ask for the JWT-SVID with the Anthropic audience, `https://api.anthropic.com`.